**Q: Several agents behind one Linear bot: how?**

Use the Multiagent extension of the Linear × Claude Managed Agents bridge (`managed-agents/linear` in anthropics/claude-quickstarts). It sets up a coordinator with a roster of subagents. Add this to the agent definition, `agents/linear-assistant.md`:

```
multiagent: {type: coordinator, agents: [./<other>.md]}
```

Here `./<other>.md` is the path to another agent's markdown file, and a further agent in this project is simply one more `agents/<name>.md` file. When you run the `ant` CLI's `ant apply`, it resolves the path and pins the version. The project's CLAUDE.md has Claude offer this option only after the base bridge works.